Lena has just reviewed what her candle shop needs to buy, and she is unsure what to type next. The inventory-planner skill in Anthropic's small-business plugin has Claude close with one line on what was decided: the total buy and the items about to run out. Claude then offers the most relevant next step with its exact trigger phrase.

When the owner wants the purchase orders drafted and sent end to end, that phrase is "reorder" (`/restock`). Claude may add up to two more from the table of the plugin's router, which matches plain-English requests to skills. Examples are "cash forecast" (`cash-flow-snapshot`) and "pay the bills" (`/pay-the-bills`).

Two limits apply. Claude makes three offers at most, and it never repeats one the owner already declined in the session. If Lena turned down the cash forecast earlier, it stays out of the closing.